**Confirming that clients can find an MCP server's issuer**

Before testing a login, you want to know that your protected Model Context Protocol (MCP) server challenges anonymous callers and publishes its URL and issuer. An unauthenticated POST shows the challenge, which should come back as `401` with `WWW-Authenticate` among the headers:

```bash
curl -i -X POST http://localhost:3000/mcp
```

The URL and issuer appear in a document fetched from a well-known path, again with no token:

```bash
curl http://localhost:3000/.well-known/oauth-protected-resource/mcp
```

That document is called the Protected Resource Metadata, or PRM, and together these two requests test discovery.